**Admin delegation roles in Claude Enterprise**

Admin delegation roles are Claude Enterprise custom roles that delegate parts of administration without granting the Owner role. A custom role with admin permissions doesn't need any user capabilities, and a role with user capabilities doesn't need admin permissions. One example is a "Finance" role that grants Billing access but no chat or Claude Code capability. Another is an "Engineering Lead" role that grants Claude Code plus Analytics view access.